A math tutoring product needs Claude Opus 4.8 to work through a student's proof and then return a grade as JSON. The developer worries that forcing a rigid format will also squeeze the model's reasoning into that format, so the plan is two calls: one to reason and one to format.

That worry is no reason to split the work. Structured outputs on Claude Platform enforce a JSON schema through a compiled grammar, and thinking is the part of a response where Claude reasons. On Claude Opus 4.8, as on Claude Mythos Preview and all models numbered 5.5 or lower, grammar state resets between sections of the response. Thinking therefore stays free of the schema.

The developer can use thinking and a schema in one request. The schema needs to describe only the grade object, and the reasoning isn't required to match it.